**No safety records arriving on Claude Platform**

The lead developer of a podcast show-notes generator assigned a teammate to review safety matters from Anthropic. The teammate finds nothing of that kind in the company's bucket, and the workspace shows **Not copied to your storage**.

That label belongs to **Safety Case and Transcript storage**, a workspace setting in Enterprise Frontier Safeguards (EFS, in beta) that is optional on Claude Platform. It means Anthropic doesn't copy Transcripts (readable prompts and responses) or Safety Cases (records with status, policy categories and any enforcement action) to the company's storage.

With no bucket under this setting, the team gets Safety Cases only if the organization has access to the Safety Cases API. The lead has two things to check: whether the organization has that access, and whether a bucket should be selected under the setting so that Safety Cases and Transcripts are sent there.